**What can Maryland Community Compass tell me about a specific lot I'm thinking of developing?**

That is the job of its Site Feasibility feature, which evaluates sites parcel by parcel across hundreds of federal, state, and local datasets. The data includes property records and overlays for Maryland's place-based programs, among them Opportunity Zone, Enterprise Zone, and Sustainable Community. Maryland Community Compass also covers environmental cleanup sites, historic register listings, conservation easements, and green infrastructure. For Baltimore City, it includes Vacant Building Notices. With the platform added, Claude can answer questions about a Maryland parcel using the read-only tools on the platform's MCP server.